Claude Sonnet models have these token counts for the tool use system prompt, which the Claude API adds automatically when a request provides at least one tool:

| Model | `tool_choice` `auto` or `none` | `tool_choice` `any` or `tool` |
| :-- | :-- | :-- |
| Claude Sonnet 5.6 | 285 | not listed |
| Claude Sonnet 5.5 | 286 | not listed |
| Claude Sonnet 5 | 354 | 474 |
| Claude Sonnet 4.6 | 497 | 589 |

The counts exclude the tokens of tool definitions, `tool_use` blocks and `tool_result` blocks, which are billed in addition.